**Public verification link**

The public verification link is part of every Claude Academy completion badge, the award earned by passing a course's quizzes on academy.claude.com. Each badge has its own. The learner can share the link anywhere, and whoever has it can use it to confirm that the badge is genuine.